**Q: Where does `/scaffold-commerce-agent` get the reference code?**

Step 1 of this commerce-builder plugin command tells Claude how to find it. If `shopping-agent/core/shopping_agent/backend.py` exists in the current repo, that repo is the reference. Otherwise Claude uses a local clone, or clones `https://github.com/anthropics/commerce-agents.git` under `/tmp`. It is also told to note the tag or commit, which later appears in the plan played back to you for approval.

The command then has Claude read the reference files before writing any code. These include shared modules such as `fencing.py`, `memory.py`, and `streaming.py`, and the chosen role's `backend.py`, `config.py`, `prompt.py`, `gates.py`, and `executor.py`.